**I put `"type": "cloud"` and `networking` at the top level of my Managed Agents environment JSON. Is that the right nesting?**

They belong one level down. The body of `POST /v1/environments` in Claude Managed Agents (beta `managed-agents-2026-04-01`) has a `name` and a `config` object. For a cloud environment, `config.type` is `"cloud"`, and network access is described in `config.networking`:

```json
{
  "name": "my-dev-env",
  "config": {
    "type": "cloud",
    "networking": { "type": "limited", "allow_package_managers": true, "allow_mcp_servers": true }
  }
}
```

Note that `type` shows up twice with separate meanings. Directly inside `config` it names the kind of environment, and inside `networking` it names the kind of network access, `"limited"` in this example. A session later refers to the environment through its `environment_id` field.